**Listing two callers in `allowed_callers`**

`allowed_callers`, the Claude API tool definition field used for Programmatic Tool Calling (PTC), accepts more than one caller. According to the Claude Cookbook PTC tutorial of November 24, 2025, including both `direct` (invocation by the model) and `code_execution_20250825` (invocation by code in the code execution environment) lets either one call the tool. PTC uses the beta messages API, and only tools that are safe for programmatic or repeated execution should be opted in. In Python, for a tool definition named `tool`:

```python
tool["allowed_callers"] = ["direct", "code_execution_20250825"]
```